**`next_page` in activity order**

`next_page` is the pagination token of the Claude Compliance API's remote session list (Claude Enterprise); you return it as the `page` parameter. Under `order_by=updated_at`, repeat all other parameters unchanged on each request and continue until the token is `null`, which happens once the list has followed new activity up to the present. Expect some extra rows: sessions whose last activity came shortly before your time bound, sessions already seen in an overlapping run, and a second entry within the same run for a session that is active while you page.